**I assumed CodeRabbit's quality checks were just for AI-written code. Do our human engineers' changes get held to the same rules?**

They do, so that assumption is mistaken. CodeRabbit, a code review platform powered by Claude, offers custom pre-merge checks and code guidelines, and its Claude Marketplace listing says these enforce a team's bar automatically "for both human and agent-written code." Pre-merge checks are checks applied before a change is merged, and in CodeRabbit they are custom, reflecting the team's own standards. The listing frames the goal as setting consistent quality standards, whether an engineer or an AI agent wrote the change.